A stop in openshell-policy, the anthropics/claude-quickstarts reference that runs Claude Managed Agents tools in NVIDIA OpenShell sandboxes, is local to a single sandbox host. It covers that host's ledger and the sandboxes listed by that host's gateway. It does not affect the dispatcher on another host, nor sessions of the same agent running on cloud environments. At the Managed Agents API itself, a stop holds, archives and revokes nothing.